**The `transformations` field and oversized images**

`transformations`, placed on an image block in a Claude API request, can disable the silent downscale of large images. With `oversized_image` set to `"error"`, an image that would have been resized gets a 400 response, and the error names the size that fits. An image counts as oversized above 2576 px or 4784 visual tokens on Claude 4.7 and later models, and above 1568 px or 1568 visual tokens on others. Add this to the image block:

```json
"transformations": {"oversized_image": "error"}
```